**Steps after a 502 from Create a version?**

*Plugins API, Claude Platform. Create a version gave me a 502. Short procedure, please.*

A `502` is a `5xx`, so the version might have been stored. Check in this order:

1. List the plugin's versions.
2. Narrow the list to versions newer than the `latest_version_id` that you recorded before uploading. If you recorded nothing, use the versions created since your first attempt.
3. If one of those is yours, continue with it and skip the resend.

A version is yours when its `created_by` is an `api_actor` with your key's `api_key_id`. Compare `release_notes` too if several runs share the key or you don't know the ID. Send the upload again only when none of the newer versions is yours.